# How to get a gross margin from a QuickBooks profit-and-loss report

These steps follow Trap 2 in the QuickBooks report traps file of Anthropic's Small Business plugin (`small-business/shared/quickbooks-report-traps.md`). They apply the file's general principle: a convenience answer from a QuickBooks tool, such as a `summary` object or a readiness flag, cannot be trusted when the rows contradict it, so a skill totals the rows itself and believes the call that returned rows.

**1. Know the defect.** The profit-and-loss (P&L) response includes a top-level summary that conflicts with its own rows. In the file's example the rows show `Expenses` of USD 984,590.63, yet the summary reads:

```
totalExpenses: 0
summaryBreakdown.expenses: 0
grossProfitMargin: 100
```

The summary's `grossProfit` also equals total income. Because `netIncome` is derived from the real expense figure and is correct, the fault surfaces only when `totalExpenses`, `grossProfit` or `grossProfitMargin` is read directly.

**2. Take the inputs from reliable places.** Read income, expenses and cost of goods sold (COGS) from the report rows. The `monthlyBreakdown` data is also correct and can be used instead.

**3. Limit what comes from the summary.** Two summary fields may be read: `netIncome` and `totalIncome`. Treat `totalExpenses`, `grossProfit` and `grossProfitMargin` on the summary as unset.

**4. Check before publishing.** Run the file's sanity check on any margin figure. A gross margin of exactly 100%, or a business showing zero expenses against real revenue, means the trap fired.

**5. Recompute if the check fails.** Do not report the suspect figure. Work it out again from the rows.